**The Agility CMS connector for Claude**

The Claude marketplace on claude.com lists a connector for Agility CMS. Its listing describes Agility CMS as a headless content management system "built for teams that want marketers in control and developers unblocked." The connector is an MCP server, meaning a service that supplies an AI assistant with tools it can call. This one gives the assistant authenticated access to the user's Agility instances. Developers and marketers can then model content, author pages, publish updates and manage media by writing requests in natural language, where they would otherwise click through admin screens.

By the listing's count, the server has 27 tools, and together they cover the full authoring and publishing workflow. The work falls into six areas. The first is discovery of instances, locales, containers and sitemaps. The second is structure: content models, component models and page templates can be inspected or changed. The third concerns content items, which can be retrieved, created, updated, published or deleted across multiple locales. Page composition is the fourth, with pages assembled from zones and modules. Media handling is the fifth and covers uploading, browsing and removing media. The last area is moving items and pages through approval.

The server is not tied to one instance. It works across multiple Agility instances held under one account, and the listing names the organizations this serves: agencies and enterprises with several brands. Such a team can switch contexts from one instance to another within a single conversation.